An ARR bridge, as laid out in the `unit-economics` skill of Anthropic's private-equity plugin (anthropics/financial-services), traces annual recurring revenue (ARR) from its opening to its closing level. The order is Beginning ARR → New → Expansion → Contraction → Churn → Ending ARR. It is one of the skill's ARR and revenue quality metrics. Alongside it, the skill instructs Claude to differentiate between contracted ARR and actual recognized revenue.